The maintainer of a travel-deals app shipped a Claude integration with `web_search_20250305`. He now sees similar names with later numbers and worries that his app will break unless he rewrites it this week.

The number is a date. Most Anthropic-provided tools on the Claude API have a `_YYYYMMDD` suffix in their `type` string. Anthropic releases a new version when a tool's behavior, schema or model support changes, and the older versions stay available so that existing integrations keep working. His app can stay on its current version.

Switching models calls for a check, because supported models vary both by tool and by tool version. His app lets users choose a model, so he can use the Models API to find out from code whether a given model accepts web search or code execution.